**Unit test expects `ENDED` right after `cancel()` and fails. What am I missing?**

*Claude Java SDK, Message Batches API. I assumed the cancel call hands back a finished batch.*

That assumption is the bug. The `MessageBatch` returned by `client.messages().batches().cancel(...)` reports a processing status that prints as `canceling`:

```java
MessageBatch canceled = client.messages().batches().cancel(batch.id());
System.out.println(canceled.processingStatus()); // canceling
```

So a check for `MessageBatch.ProcessingStatus.ENDED` on that object doesn't match. To see the batch's status afterward, fetch it again with `client.messages().batches().retrieve(batch.id())`. Watch how the test compares statuses, too: `processingStatus()` returns a class rather than a Java enum, so use `equals` for the comparison.